**Worked example: appending instructions and file text to a Claude coding agent**

A coding agent runs on the Claude API with Claude Fable 5.2, a model with preserved thinking, so its history only grows at the end.

Claude first calls `run_tests`. While that call is open, the application returns the turn's thinking so that Claude finishes the round with its reasoning. Had the turn held thinking blocks with nothing between them, they would be checked together and could only be omitted as a set.

The operator then turns plan mode off. The order is the `assistant` message with `thinking` and `tool_use`, the `user` message with the `tool_result`, and last this message, where system messages are accepted:

```json
{ "role": "system", "content": "Plan mode is off. You can edit files." }
```

Later, `AGENTS.md` changes. Other people can edit it and the user wouldn't expect Claude to trust it, so its text travels only in a `tool_result`. The application declared `read_file` on the first request and answers Claude's calls to it. Adding the tool later in a system message also works. After the next user message, the application writes the call and result itself:

```json
[
  { "role": "user", "content": "Run the tests again." },
  {
    "role": "assistant",
    "content": [
      { "type": "tool_use", "id": "toolu_app_agents_md_1", "name": "read_file", "input": { "path": "AGENTS.md" } }
    ]
  },
  {
    "role": "user",
    "content": [
      { "type": "tool_result", "tool_use_id": "toolu_app_agents_md_1", "content": "The file's text" }
    ]
  }
]
```

Claude answers after the result. Both messages remain in the history, and the file's next version gets a fresh pair with a new `id`.